Settings for a wedding-seating planner live in a config file. To get them into the Claude client, the Python code copies each value into the process environment just before startup, a trick the developer would like to remove.

The SDK client for Claude Models on Google Cloud (Anthropic managed), in beta, accepts both values directly. Whatever you pass at creation wins over the environment variable:

```python
from anthropic import AnthropicGoogleCloud

client = AnthropicGoogleCloud(
    project="my-project-id",
    workspace_id="wrkspc_01AbCdEf23GhIj",
)
```

Other SDK languages spell the options as follows:

| Language | Project | Workspace ID |
| --- | --- | --- |
| TypeScript, PHP | `project` | `workspaceId` |
| Go | `Project` | `WorkspaceID` |
| Java | `.project()` | `.workspaceId()` |
| Rust | `.project()` | `.workspace_id()` |
| C# | `GoogleCloudClientOptions.Project` | `GoogleCloudClientOptions.WorkspaceId` |